The instructions said to tick a box reserving the storage for one client, but the developer of a boat-charter booking assistant sees no such box. The marina's bucket details are typed in, and finishing anyway is tempting.

In the Claude Console's **Connect storage** dialog box for Enterprise Frontier Safeguards (EFS), the missing checkbox is **Use this storage destination exclusively for one of your customers**. When it doesn't appear, the developer cancels the dialog box and registers the bucket with the Admin API on Claude Platform:

```
POST /v1/organizations/external_storage
```

The request sets `user_profile_id` to the marina's user profile ID. Continuing in the Console without the checkbox would leave the profile unset. It can't be added later, and other customers' data can then end up in the marina's bucket.